To isolate Claude Code costs, a team can give the tool its own Google Cloud project and rely on per-project billing. Notice of actual spend passing a chosen threshold comes from billing budgets and alerts. Enforcement of a service-level budget is handled by spend caps, which allow a manual lift and were in Preview as of October 27, 2026. Comparing Claude costs with other cloud costs is done through BigQuery exports. All four are native billing capabilities of Google Cloud.